A scientist has shown her data engineering colleague a nicely standardized file that Claude produced from a plate reader export. The engineer likes the result but has an objection: the company's production pipeline has to perform the same conversion reliably, and a one-off chat is not something he can build on.

The Instrument Data to Allotrope skill for Claude covers this handoff. Besides converting raw instrument files into Allotrope Simple Model (ASM) JSON or flattened 2D CSVs, the skill generates exportable Python parser code. That code exists so that data engineers can reliably replicate the conversion in production pipelines. The scientist uses `instrument-data-to-allotrope` in Claude.ai or Claude Code to convert the export and generate the parser, and the engineer takes the exported Python code into his pipeline instead of rebuilding the logic from the output file.